Two questions come up when reviewing a hillclimb variant: what changed since the previous version, and what changed since the baseline. The step from vN-1 to vN, taken from change.patch, is stored in `incremental`. The total difference from baseline, recomputed using snapshots, is stored in `cumulative`. Both are arrays of `{ rel_path, unified_diff }` inside the optional `diffs` field of a `Variant` in the hillclimb/v2 `state.json`.